**Q: Our AI vendor's contract says nothing about binding its own providers. Does claude-for-legal give me wording to propose?**

It does. When flow-down language is absent, the `vendor-ai-review` skill in Anthropic's claude-for-legal repository has Claude produce a specific redline, or proposed edit, from this template:

> "Add to §[X]: Provider shall ensure that any third-party model providers, infrastructure providers, or subprocessors used in delivering the Services are bound by obligations with respect to [Customer Data / AI training / data retention / confidentiality] no less protective than those set forth in this Agreement, and shall be responsible for any breach of this Agreement caused by such third parties."

The clause binds the downstream parties and makes the Provider answer for their breaches. It is a draft to review with counsel before sending externally.